**Q: My manager said "just use Claude through AWS." How many ways is that, actually, and does my SDK code change between them?**

There are three separately documented routes for AWS customers, and each has its own SDK client, so the code does change. Claude Platform on AWS uses `AnthropicAWS`. Claude in Amazon Bedrock uses `AnthropicBedrockMantle`. Amazon Bedrock reached through `bedrock-runtime` uses `AnthropicBedrock`. Ask your manager which of the three your team means before writing anything, because the client follows from that answer. Watch the last two names: both contain "Bedrock", yet the one ending in `Mantle` belongs to Claude in Amazon Bedrock, and the shorter `AnthropicBedrock` belongs to the `bedrock-runtime` route.